**Annotated snippet: choosing the next step after a failed transcript read (Compliance API, Python)**

The function below handles failures from `GET /v1/compliance/apps/sessions/local/{session_id}/messages`, which pages through the transcript of a session that ran on a user's machine. It receives the HTTP status, the parsed JSON body and the query parameters that were sent.

```python
def next_step(status, body, params):
    details = body.get("error", {}).get("details") or {}
    code = details.get("error_code")
    if status != 400 or code != "transcript_page_read_limit_exceeded":
        return "other_error", None
    if params.get("order") == "desc":
        fresh = {k: v for k, v in params.items() if k not in ("order", "page")}
        return "restart_oldest_first", fresh
    return "mark_incomplete", None
```

**The test.** No other Compliance API endpoint raises this error, which means that a page of a very large session is too large to read. Its type, `invalid_request_error`, is common to the other 400s, and its message might be reworded, so the code checks `error.details.error_code`.

**The `desc` branch.** The failed request is never repeated. Removing `order` and `page` starts a new walk (one pass through the session's pages) from the oldest message, and sending `order=asc` would be equivalent. The caller follows `next_page` until it is `null` and skips messages whose `id` it already stored, since IDs stay the same across both read directions. For this walk the caller sets a request timeout of at least 5 minutes. The function leaves `limit` untouched because lowering it is not a dependable way around the error.

**The last branch.** When an oldest-first request fails, it is not retried either. The caller keeps the pages it has, records the session as incomplete and moves on with the export. You then contact your Anthropic representative with the `request-id` response header.